**Exercise: where do the extra tokens go?**

*Setup.* Claude Opus 5.5 was asked whether six engineers who run a monolith with 40 deploys a week should split it into microservices, with a recommendation in under 200 words. Anthropic sent the prompt through the Claude Messages API three times at every effort level, effort being the setting for how many tokens Claude spends on a response. The ranges were:

| Effort | Thinking tokens | Output tokens |
| --- | --- | --- |
| `max` | 2,958–6,427 | 3,352–6,835 |
| `xhigh` | 234–275 | 655–722 |
| `high` | 19–116 | 450–578 |
| `medium` | 77–97 | 540–569 |
| `low` | 14–16 | 468–495 |

*Question.* Output at `max` is several thousand tokens and output at `low` is under 500. Did the user receive a much longer recommendation at `max`?

*Answer.* No. The visible reply held at roughly 400–480 tokens across all five levels, because the 200-word limit in the prompt fixed its length. The growth is in the thinking column, which climbs from 14–16 tokens at `low` to thousands at `max`, and the output column follows it.

*Reproducing the columns.* In the Python SDK, both numbers come from the usage data on the `response` that `client.messages.create` returns:

```python
output = response.usage.output_tokens
details = response.usage.output_tokens_details
thinking = details.thinking_tokens if details else 0
```

The last line records zero when `output_tokens_details` is missing.

*Limits of the table.* These figures describe one prompt on Claude Opus 5.5. Another prompt or another model produces other counts, so the table illustrates a pattern and does not predict usage for a particular application.